Scrap rose on a moulding line last week, and a process engineer wants to know whether it tracked a temperature drift. The scrap records and the temperature log come from different systems, and nobody can say which time zone the log uses.

For this case Anthropic's Claude for Manufacturing plugin gives its skills a firm instruction. The shared file `absent-is-not-zero.md` tells them to refuse to correlate across sources whose time alignment cannot be established. The file explains that "a spurious correlation presented confidently is worse than no correlation, because it closes an investigation." A spurious correlation is an apparent link that is not real. Under this rule the skill declines to match the two sources for the engineer while their alignment is unknown.